`claude mcp add-from-claude-desktop` copies Model Context Protocol (MCP) servers from the Claude Desktop chat app into the Claude Code CLI. The chat app is a separate app from Claude Code, and the servers are copied from its `claude_desktop_config.json` file. Run the command on macOS or WSL:

```bash
claude mcp add-from-claude-desktop
```